**When my Claude Managed Agents agent greps a file or runs a shell command, is that happening on my laptop?**

Not when the session uses a cloud sandbox. A cloud sandbox is an isolated Linux container on Anthropic-managed infrastructure, and the session's tools and code run inside it.

The two actions you named both come from the agent toolset, which is the set of built-in tools that the agent uses in its sandbox. It has eight members: bash, read, write, edit, glob, grep, web fetch and web search. A grep through a file or a bash command in such a session therefore executes in the Linux container, away from your own machine.